A parent messages a piano teacher to ask when there is room for a trial lesson. The teacher's week is scattered, and she does not want to scroll through her GoHighLevel calendar hunting for gaps and then type them into a reply.

The `find-free-times` skill handles both steps. It belongs to Appointment Booking for GoHighLevel, a MakeBox plugin in the Claude marketplace. The skill finds free appointment times in a GoHighLevel calendar and turns them into an offer for a customer.

It is meant for questions like "when am I free", and for requests about open slots, availability or the next opening. The teacher asks for her open slots, and the free times come back as an offer for the parent. Booking the chosen time is the job of a separate skill, `book-appointment`.